**Q: My Claude agent runs for a long time in one session, and I've been planning to write my own logic to trim the history. Is there something built in?**

There is: context editing, a context management capability of Claude 4 models that manages context automatically so long sessions stay manageable. It offers two strategies. Tool use clearing (`clear_tool_uses_20250919`) removes old tool results when the context grows large. Thinking management (`clear_thinking_20251015`) manages extended thinking blocks and requires thinking to be enabled. You can configure the triggers and the retention policies, which govern when editing happens and what is kept. Context editing works on the current long session; carrying lessons across separate conversations is the job of Claude's memory tool (`memory_20250818`).